**Compiler can't find `DocumentBlockParam` under `com.anthropic.models.files`. Wrong package?** *`FileMetadata` resolved fine from there, so I figured everything file-related in the Claude Java SDK lived together.*

Yes, it's the wrong package. The two Files API classes, `FileMetadata` and `FileUploadParams`, come from `com.anthropic.models.files`. `DocumentBlockParam`, the class you use to reference an uploaded file from a message, comes from `com.anthropic.models.messages`. These three imports cover an upload followed by a message reference:

```java
import com.anthropic.models.files.FileMetadata;
import com.anthropic.models.files.FileUploadParams;
import com.anthropic.models.messages.DocumentBlockParam;
```

Add `java.nio.file.Paths` if you upload from a path on disk. These imports go with the non-beta Files API, reached through `client.files()` with no beta header, which needs version 2.56.0 or later of the Claude Java SDK.